**Block (default)** and **Allow with no check** are the two options of **Files over the limit** in the beta file checks of Inference hooks (Claude Enterprise). They apply to a covered file larger than your size limit. **Block (default)** refuses it, except in shadow mode or outside the rollout percentage. **Allow with no check** passes it with no file frame, so your AI security server gives no verdict on it, and a member can skip the check by making a file larger than the limit.